**Body fields and length limit for Update RBAC Group**

*What can I send in the body? Max length on the name?*

The Claude API's beta Update RBAC Group endpoint (`POST /v1/organizations/rbac_groups/{rbac_group_id}`) has one body parameter, `name`, which is the name of the RBAC Group. Its type is optional string or null. A string value must be 1 to 255 characters long (`minLength: 1`, `maxLength: 255`), so an empty string falls below the minimum. A typical body:

```json
{
  "name": "Engineering"
}
```

Only Claude Enterprise organizations can use the endpoint, and groups with source type `"scim"`, meaning those provisioned by an identity provider, cannot be modified through it.